A site reliability engineer at a media company runs an internal event pipeline and wants it to hear about each newly discovered vulnerability the moment it is reported. Her first idea was a script that checks for changes every hour. Webhooks in Claude Security are a better fit, because they push new-finding events into her own systems in real time. Claude Security is a beta feature of Claude.ai for Claude Enterprise accounts that continuously scans codebases, and a finding is a vulnerability that it reports. She creates the webhook in Claude Security settings and wires it into her pipeline. For pulling findings into other tools and resolving them there, she would use the Claude Security API instead.